A freelance translator with a chronic condition wakes up exhausted. He has a full day scheduled, can't recall whether he skipped a pill yesterday, and has little energy for sorting any of it out.

Juno, an AI health assistant that runs on Claude, can act on requests like these. Its voice and text agents share roughly 50 tools, which are actions the agents can carry out, for tasks like medication tracking and calendar management. The translator can tell Juno he has taken his morning medications and have it update the log. He can ask what he has missed. On a low-energy day, he can have Juno reshape his calendar around the most important tasks and push the rest to later in the week. In Juno, Claude Opus takes the tool calls where accuracy matters most.